Once **Policy for new workspaces** is set for Enterprise Frontier Safeguards (beta) on Claude Platform, Anthropic refuses any request that breaks it. Two kinds of request are covered: creating a workspace and changing one. For example, if the policy requires a customer-managed key, a request to create a workspace without such a key is refused. The policy is organization-wide and is set on the Data retention page of the Claude Console.